The `tool_choice` parameter, spelled `toolChoice` in the Java and PHP SDKs and `ToolChoice` in C# and Go, can require the executor model to call the Claude API's beta advisor tool on a given Messages API request. The value names the tool:

```json
{"type": "tool", "name": "advisor"}
```

Two conditions make the API return `400 invalid_request_error`. One is an executor model that rejects forced tool use. The other is manual extended thinking, configured as `thinking: {type: "enabled"}`, used in place of adaptive thinking.